**Q: Our agent routes easy turns to a different model and edits the system prompt as it goes. I assumed a Claude API message thread only affects the messages, so this should all still work?**

That assumption is wrong. A message thread, which lets later calls send only their new messages, also holds part of the request fixed. It therefore clashes with anything that changes a setting mid-conversation:

- a model router that switches models between turns
- a top-level change of effort or thinking
- an edit to `system` or `tools`

Your agent does two of these. Before adopting a thread, list every latency technique you have in play and check each against the thread's field rules and its unsupported features.